Search results left a hobbyist confused. She is building a birdwatching log in C# that has Claude tidy up her sighting notes, wants to bookmark the project home of the client library she installed, and sees more than one candidate with a similar name.

The Anthropic C# SDK, Anthropic's library for calling the Claude API from C# applications, has its repository on GitHub at https://github.com/anthropics/anthropic-sdk-csharp. The owner in that address is `anthropics`, with a final "s", and the repository name is `anthropic-sdk-csharp`.

Some of the confusion has a history. The `Anthropic` NuGet package is the official SDK from version 10 onward, whereas versions 3.X and below under that name were the community-built tryAGI SDK, which has since moved to the `tryAGI.Anthropic` package. If her project references `Anthropic` at version 10 or later, the address above is the one to bookmark.